Releases before 3.0.0 need special handling when a Claude Enterprise research preview MCP tunnel has to be checked after a leak. The rule covers tunnels whose page says "Use connect tokens for this tunnel" or shows a **Beta token**. For a tunnel on such a release, ask your Anthropic account team for the check. Until that check, revoke no certificate. A revoked certificate authority makes requests fail immediately on any install that still uses it.